**Q: I've done patent work for years, so let me confirm: Claude for Legal's FTO and infringement agents stop short of giving an opinion or a finding?**

Correct. Both agents in the `ip-legal` plugin of Anthropic's Claude for Legal are limited to triage. The FTO Triager (FTO means freedom to operate) gives a structured first look at potentially blocking patents and is described as "triage, not an opinion." The Infringement Triager works across trademark, copyright, patent and trade secret, and it gives "factors, not a finding."

```
/ip-legal:fto-triage
/ip-legal:infringement-triage
```

This fits the repository's general warning that every plugin output is a draft for attorney review, not legal advice, a legal conclusion or a substitute for a lawyer.